**Q: Updated Claude Code, and now my Java tools have no network in the sandbox. Fix?**

Reinstall the `@anthropic-ai/sandbox-runtime` package with the option `--prefix ~/.npm-global`. That is the remedy the Claude Code changelog gives for Java tools that lose the network.

The background is a change in Claude Code 2.1.345: the sandbox now looks for `@anthropic-ai/sandbox-runtime` on your PATH. The changelog makes the reinstall conditional, naming it as the step to take if Java tools lose network access.